Priya is writing a validator for content blocks in the Claude Messages API, and one of her test cases points at a tool called `weather.lookup`. She wonders whether a dot is allowed when a block refers to a tool by name. The relevant type is `ToolReferenceBlock`, which has two fields: `type`, with the value `"tool_reference"`, and `tool_name`, a string of 1 to 256 characters matching `^[a-zA-Z0-9_-]{1,256}$`.

That pattern permits letters, digits, underscores and hyphens only. A dot does not match it, and neither does a space or an empty string. Priya renames the tool in her test, and the block becomes valid:

```json
{
  "type": "tool_reference",
  "tool_name": "weather_lookup"
}
```

Her validator also rejects any `tool_name` longer than 256 characters.